**I'm budgeting for a team of five on the Claude API. I heard each developer gets free code execution hours. Is that how it works?**

The free allowance is per organization, not per developer. An organization gets 1,550 free hours of the code execution tool per month, and beyond that the tool costs $0.05 per hour. An organization that used 1,650 hours in a month, for example, would pay for 100 hours, which comes to $5. There is one exception: code execution is free when used with the web search or web fetch tools, the server-side tools that let Claude search the web and retrieve page content. The hourly charge applies otherwise.